**Q: I wrote a careful description for my Claude Code mod's tool, but Claude acts as if it never read it. Doesn't it always see the description?**

Not always. When MCP tool search defers a registered tool, Claude sees only its name, and the description stays out of view until Claude searches for the tool. If Claude should consider it on every turn, add `isDeferred: false` to the registration, which loads the full tool upfront:

```javascript
on('session.start', async ($, e, next) => {
  await $.tool.register({
    name: 'ticket',
    description: 'Look up a ticket by its id and return its title and status',
    inputSchema: { type: 'object', properties: { id: { type: 'string' } }, required: ['id'] },
    isDeferred: false,
  })
  return next(e)
})
```

Check your version too. The field needs Claude Code v2.1.293 or later, and earlier versions ignore it.